Naming Anthropic's service principal in an AWS KMS key policy doesn't single out your organization. All organizations on Claude Platform on AWS share `aws-external-anthropic.amazonaws.com`, so a policy for a customer-managed encryption key (CMEK) needs a further check that ties the grant to workspaces in your organization's own AWS account. The `aws:SourceArn` condition supplies that check. When you edit the policy, leave it on the statement that allows encryption and decryption and also on the statement that allows `kms:DescribeKey`, since both grant access to the shared principal.